Sending a file up to Claude Platform and asking which files a Claude Managed Agents (beta) session has are opposite tasks that hit the same path. The method tells them apart. An upload is a `POST` that attaches the local file with `-F`, and the cURL command for it has no beta header. A listing is a `GET` with a `scope_id` query, and its command adds `anthropic-beta: managed-agents-2026-04-01`. The shared path is `/v1/files`.

```bash
curl "https://api.anthropic.com/v1/files?scope_id=$SESSION_ID" \
  -H "x-api-key: $ANTHROPIC_API_KEY" \
  -H "anthropic-version: 2026-10-21" \
  -H "anthropic-beta: managed-agents-2026-04-01"

curl -X POST https://api.anthropic.com/v1/files \
  -H "x-api-key: $ANTHROPIC_API_KEY" \
  -H "anthropic-version: 2026-10-21" \
  -F "file=@path/to/file.txt"
```